A promotion gate for a publishing house's copyedit plugin lets a version go live only when its safety check reads `pass`. It refuses an old version with no result and another carrying a warning, and the developer wonders whether the platform is equally strict.

It is less strict. With content scanning (an organization setting in claude.ai) turned on, the Claude Enterprise Plugins API allows a version to become the served one when its `content_scan` is `null`, meaning never scanned, or has `status` `completed` with `assessment` `pass` or `warn`. The scan does not withhold those versions from members, who still need the plugin to be available to them through its installation settings.

A version whose `status` is `processing` is different. The plugin is withheld while that version is served, and choosing it with `POST /v1/organizations/plugins/{plugin_id}` returns `409 scan_pending`.